**Surely adding a second, smarter model through Claude's advisor tool means paying the smarter model's rates for everything?**

No, and avoiding that was the point of the design. When the advisor tool launched in beta on the Claude API on April 9, 2026, the bulk of token generation happened at executor-model rates. The executor is the faster model in the pair, while the higher-intelligence advisor model contributes strategic guidance mid-generation.

On quality, the stated result was that long-horizon agentic workloads got close to what the advisor model would achieve working solo. Read both claims as worded: quality was "close to" advisor-solo, and the executor rates covered the bulk of the tokens, not all of them. Requests needed the `advisor-tool-2026-03-01` beta header.